Placing an already uploaded spreadsheet inside a Claude Managed Agents session happens when the session is created. The TypeScript request names an existing agent and environment, and it also carries an entry of type `"file"` that pairs the upload's ID with a mount location. That entry belongs in the `resources` array of the beta method `client.beta.sessions.create`; the example below enables `async_tools` too.

```typescript
// file is the result of client.beta.files.upload
const session = await client.beta.sessions.create({
  agent: agent.id,
  environment_id: environment.id,
  async_tools: { type: "enabled" },
  resources: [
    { type: "file", file_id: file.id, mount_path: "/inventory.csv" },
  ],
});
```